Most of a satellite-imagery startup's stack sits on Google Cloud, and its lead engineer wants the tile-labeling agent's model calls to go there too, with the remaining pieces kept on the company network.

Self-hosted Claude Managed Agents is arranged that way. Four components run inside your network: your applications, the server (`cma-server`), its database, and your workers, which are the programs that run the agent's shell and file tools. Applications call the server, workers poll it for work, and the server stores its data in the database.

Model calls are made by the server, which sends each one to the inference provider that you configure. The default is the Claude API, so the startup has to configure a different provider. The alternatives are Amazon Bedrock, Claude Models on Google Cloud (Google managed), Microsoft Foundry, or your own model gateway. This team would pick Claude Models on Google Cloud (Google managed).